At month end, a consultancy's script labels all claude.ai projects with cost centers and then finance pulls a report. Most of the month's spend shows no cost center at all.

The timing is the cause. A Claude Enterprise project tag, a label made of a tag key such as `cost_code` and a value such as `CC-4410`, counts in usage and cost reports only from the moment it is set. Usage is attributed to the value that the project had when the usage occurred.

The fix is to tag each project before work starts in it, through the Admin API (beta, header `ce-project-tags-2026-10-09`). Gaps behave the same way: if a tag is removed for a while, usage during that period stays untagged in reports, even once the tag is set again. To move a project to another code, send the new value directly.